Partner skills are skills in the Claude apps that come from Anthropic's partners. Each is built to work with its partner's MCP connectors, which are connections that let Claude reach external services and data. A partner skill is, like any skill, a task-specific procedure that Claude loads when a request matches it. Partner skills sit alongside three other types: Anthropic skills, organization-provisioned skills, and custom skills.